**Worked example: a $20 budget and two routes to a shorter wait**

A team runs a document-tagging service on the Claude API and asks `/claude-api latency-optimize`, the claude-api skill's latency workflow, to speed it up with a testing budget of $20. All figures below are illustrative.

**Spending.** Billed runs need approval, and the named budget supplies it for every run that fits inside $20. A further run that would pass the limit needs a new yes. The budget does not authorize a commit or a branch switch; those are asked about separately. If the team later agrees to start a sibling workflow such as `cost-optimize`, its billed runs and sign-offs need their own approvals.

**Timing.** The team has a latency figure from last month, and it is not used as the baseline, because traffic load and time of day shift latency. The current setup is timed again in the same run as the changes, with identical tasks sent from one client.

**Report.** Seconds, quality and cost appear together:

| Setup | Wait | Eval quality | Cost |
|---|---|---|---|
| Current | 12 s | baseline | baseline |
| Changes that add no cost | 9 s | held | unchanged |
| Those plus a paid option | 6 s | held | higher |

The 6-second result depends on paying more, so the 9-second row stands beside it to show what the no-added-cost changes achieve alone.

**Wording.** "Add no cost" describes dollars only. The middle row could not be called safe or unable to change answers until the eval, the project's quality test, had confirmed it.